# Loading Claude cost data into a warehouse table

The beta Usage and Cost Analytics API maps neatly onto a fact table, because it returns one row for each combination of dimensions that has data. This Python SDK loader extracts a week of daily cost for a Claude Console organization:

```python
import anthropic

client = anthropic.Anthropic()

rows = client.beta.organization.analytics.cost.list(
    starting_at="2026-09-01T00:00:00Z",
    ending_at="2026-09-08T00:00:00Z",
    time_bucket_width="1d",
    group_by=["workspace_id", "model", "service_tier", "context_window",
              "inference_geo", "cost_type", "token_type"],
    limit=1000,
)

records = [
    (r.starting_at, r.group.workspace_id, r.group.model, r.group.service_tier,
     r.group.context_window, r.group.inference_geo, r.group.cost_type,
     r.group.token_type, r.cost.amount)
    for r in rows
]
```

**Completeness.** Here `limit` counts rows. Teams who know the legacy Claude Enterprise `usage_report` and `cost_report` will recall a different shape: `limit` counted time buckets, which came oldest first, included empty ones and kept no more than their top 100 groups. The newer rows have no such cap per bucket, and they can be ranked by a metric over the full range with `order_by` or ordered by time bucket.

**The workspace lookup table.** Fill it from List Workspaces with `include_default=true`; otherwise the default workspace is missing and its cost rows find nothing to join to. Those rows hold the default workspace's own `wrkspc_` ID, which also works in `workspace_ids[]`. For an ID that fails the join, Get Workspace returns `"name": "Default"` when it's the default workspace.

**Filtered loads.** A job that filters on `models[]` should treat an empty result with suspicion. An unrecognized model name matches nothing and raises no error, whereas the legacy Claude Enterprise reports reject it with a 400 error.